If an API key leaks, someone could try it from an address that the organization never uses. A Claude Console beta added on November 5, 2026 addressed that case by rejecting requests to covered services from unlisted addresses. Each organization could list as many as 1,000 entries, made up of CIDR ranges or individual IPv4 and IPv6 addresses. The feature was called IP allowlisting.